**Deploying, managing and operating servers: three kinds of work in Hostinger Connector**

The Hostinger Connector plugin, available in the Claude marketplace for use from Claude Code, covers Hostinger's Websites, Domains & DNS, Ecommerce, Email, Email Marketing, WordPress, Subscriptions & Payments, and VPS services. The features in its listing can be sorted into three kinds of work, compared below.

| Kind of work | What the plugin's listing includes |
|---|---|
| Deployment in one prompt | Static sites; Node.js apps (built on Hostinger); full WordPress site imports; WordPress plugins and themes; static and PHP sites on the Agency Plan |
| Management beyond deployment | Searching and registering domains; editing DNS records and snapshots; checking build logs; managing mailboxes, online stores, email marketing contacts, subscriptions and orders |
| VPS control | Firewalls, snapshots and monitoring |

Deployment puts something onto Hostinger: a site, an app, or a WordPress plugin or theme. Two of its entries carry qualifiers. Node.js apps are built on Hostinger, and the entry for static and PHP sites applies to the Agency Plan.

Management work deals with what surrounds a site, from its domain name and DNS records to its mailboxes, store, marketing contacts and orders. Build logs belong here too, since Claude can check them through the plugin.

Snapshots appear twice in the table. Through Hostinger Connector, Claude can edit DNS records and snapshots, and it can separately control VPS snapshots along with VPS firewalls and monitoring.